**A `claude-lock.json` turned up in our repository and nobody remembers writing it. Which tool does it belong to?**

`claude-lock.json` is used by `ant apply`, the Anthropic CLI command that keeps agents, environments, skills, memory stores, vaults and deployments as version-controlled files. If your team manages Claude Platform resources with the `ant` CLI, that is the tool connected to this file.

`ant apply` accepts six flags, which you may meet in your team's scripts or CI setup:

```text
--dry-run
--yes
--force
--prune
--upgrade
--lock-file
```

Note the two spellings: the file is `claude-lock.json`, and the flag is `--lock-file`.